A solo developer named Kofi builds a desktop note-taking app that acts as an MCP client. He keeps a spreadsheet of login identifiers, one per server, and wishes his app could say "look me up at this web address" instead.

OAuth Client ID Metadata Documents work that way. The Model Context Protocol proposal SEP-991, created 2025-07-07, proposed them as an additional client registration mechanism, as specified in draft-parecki-oauth-client-id-metadata-document-03. The OAuth client uses an HTTPS URL as its client identifier, and that URL points to a JSON document containing the client's metadata.

Kofi would publish such a JSON document and send its address as the identifier:

```
client_id=https://app.example.com/oauth/metadata.json
```

SEP-991 is a Final proposal kept as a historical record, so Kofi should confirm the details in the current MCP specification before shipping.